An office manager is happy for an agent to read the shared inbox and pull figures from the sales database. He is not happy with the idea that it could also send messages or restructure tables, since the same tools allow both.

Anthropic's Zero Trust for AI Agents guide handles this with capability restrictions, which limit what permitted tools can do. Its examples match his case: an email tool might be restricted to reading, with send capability requiring separate authorization, and a database tool might permit queries but prohibit schema changes. As for where to set this, the guide says that in larger enterprise services such as Active Directory it typically takes the form of role-based access controls (RBAC) on the provisioned account, so the account given to the agent carries only the narrower role.